**After moving or deleting a local plugin marketplace**

If you added a Claude Code plugin marketplace (a catalog of plugins) from a local path and later moved or deleted that folder, Claude Code can no longer find it. You can put the directory back where it was. You can also remove the marketplace and then re-add it from wherever the folder lives now. The error that describes this situation is `Marketplace directory not found at path: <path>`.